**I run fund accounting and we basically live in spreadsheets. I assumed Claude for Excel would be the natural fit for our work. Am I on the right track?**

Yes. Anthropic's guide "The AI investment firm" says fund finance work suits Claude for Excel, used alongside the rest of the Claude for M365 suite, with fund-administration skills. The guide gives two reasons for the match: the work follows set rules in Excel, and it gets audited. The work it has in mind includes the month-end close and a shadow net asset value (NAV) calculation checked against the fund administrator's NAV, both of which it calls good places to start.